**Starting the background drain in Python, TypeScript and Go**

*We have services in three languages and want each to wake a Claude Managed Agents self-hosted worker from a webhook. How do I kick off queue processing without holding up the HTTP response?*

The drain, meaning the loop that claims work items until the queue is empty, starts in the background with each language's own mechanism:

- **Python:** call `asyncio.create_task(drain())`, where `drain()` is your coroutine holding that loop. Keep a reference to the task if your framework may garbage-collect it.
- **TypeScript:** launch the drain as a detached promise.
- **Go:** run it in a goroutine off `context.Background()`.

One condition applies to all three: the process must keep running until the drain has finished. The handler itself returns right away, since a session run outlasts the webhook delivery timeout.